**Comparing an uploaded draft against retrieved style rules**

An editing tool has three things to send Claude at once: a writer's draft as a document, several passages from the house style guide found by search, and the instruction "check this draft." One user turn in the Claude Messages API can hold all of them. The draft goes in a document block, the instruction in a `text` block, and the style passages in `search_result` blocks, which carry a source and title for citation. User messages let those blocks sit beside any content type, images included. Tool results are stricter and reject other block types next to search results.